**Q: Our brokered gateway sign-in for Claude Desktop on 3P never needed `offline_access`. Does enabling the browser fallback change consent, or what the app keeps on the device?**

Both can change. The OS identity broker, the operating system's built-in Microsoft sign-in component, never asks for the `offline_access` scope, but the browser sign-in can. If your tenant requires consent for that scope, grant it before you set `"browserFallback": true` in `inferenceGatewayOidc` or `inferenceIdpOidc`.

Storage differs as well. With the broker, Claude Desktop keeps only a reference to the signed-in account. After a fallback, it stores any refresh token that Entra ID returns. An organization that allows only the broker to hold refresh tokens should leave the fallback off. Claude Desktop versions before 19.28495.1 ignore the setting.